A confirmation prompt appears in Claude Code when someone changes model or effort level in the middle of a conversation, and the reason is cost. Cached history can only be reused under the same cache key; a different model has a separate cache, and the effort level belongs to the key. Either change means the whole conversation is processed as fresh input at full price on the following turn. Moving in or out of plan mode under `opusplan` triggers this too, since it swaps models every time. The two commands that carry the confirmation are `/model` and `/effort`.